When an agent gets one evaluation task wrong, a developer wants the question asked, the expected answer, the answer given, the time spent and the tool activity side by side. The Claude Cookbook "Tool evaluation" notebook (September 10, 2025) puts these in each per-task entry of its report, labeled Prompt, Ground Truth Response, Actual Response, Correct (✅ or ❌), Duration and Tool Calls. A Python comment in its agent loop gives the shape of that last JSON value:

```python
tool_metrics = {}  # {tool_name: {"count": N, "durations": [X1, X2, ...]}}
```

The agent's own account of its steps follows under Summary, and its critique of the tools under Feedback.